**Asking Claude what a photo or screenshot shows**

A product catalog tool might need a description of each item photo, and a support tool might need the error text read out of a user's screenshot. In both cases the application sends the image to Claude, which reads and analyzes it. The capability behind this is Vision. Anthropic classes Vision as a platform feature spanning the Claude Platform APIs, and its own page says where it is available.